**Creating an external key just failed with a 400, and a colleague got a 403 on the same call. Where do I look to find out which error it was?**

Read `error.details.error_code` in the response body. The Claude API's beta Create External Key endpoint (`POST /v1/organizations/external_keys`) has two error codes of its own, and each is delivered as the value of that field:

| Code | HTTP status |
|---|---|
| `user_profile_not_found` | 400 |
| `sandbox_egress_restricted` | 403 |

The status alone doesn't identify the error, because this endpoint, like any other method, can also return the API's general HTTP errors. Branch on the code instead. If yours is `user_profile_not_found`, start by rechecking the `user_profile_id` you sent.